**Q: Which of the previous-generation Claude models still give me the million-token window, and what would each one cost?**

Apart from the limited-availability Claude Mythos versions, these older models have a 1M-token context window and 128K max output. Prices are base rates per million tokens, input / output:

- **$10 / $50:** Claude Fable 5.1, Claude Fable 5
- **$5 / $25:** Claude Opus 5, Claude Opus 4.8, Claude Opus 4.7, Claude Opus 4.6
- **$4 / $20:** Claude Opus 5.5
- **$3 / $15:** Claude Sonnet 4.6
- **$2 / $10:** Claude Sonnet 5.5, Claude Sonnet 5

None of them undercuts the latest model in its own line: Claude Fable 5.2 is $8 / $40, Claude Opus 5.6 is $4 / $20, and Claude Sonnet 5.6 is $2 / $10. Where possible, default to the latest models.